**Designing an overnight Claude API batch job. How should it deal with refusals, both spotting them and getting them retried?**

Spot them inside the successful results. A refused batch request reports `result.type: "succeeded"`, and the message in that result has `stop_reason: "refusal"` plus the same `stop_details` object a regular request would get. Filtering on errored results will find none of them.

Plan the retry as your own step, because batch requests don't accept `fallbacks`. What happens if you include it depends on the beta. With a `server-side-fallback` beta, the whole batch creation fails with a 400 error that names the offending request. Without such a beta, that particular request is returned as an errored result.